**`RS256`, `ES256`, `ES384`, `ES512`: grant signing algorithms**

`RS256`, `ES256`, `ES384`, and `ES512` are the algorithms under which a workload authorization grant's signature may be accepted. The grant is a JWT that a self-hosted Claude Managed Agents deployment signs and trades for an access token. An authorization server verifies the signature with the key set that it trusts for the grant's `iss` claim. Its administrator obtains that key set, which lives at the deployment's `jwks_uri`, from the deployment's operator, who also supplies the deployment's issuer URL.